**Navigation and tab keys in the browser toolset's `configs`**

`navigate`, `new_tab`, `list_tabs`, `switch_tab` and `close_tab` are navigation and tab members of `browser_toolset_20260801`, the browser toolset in the Claude API beta Messages endpoint (POST `/v1/messages`). A member is one part of the browser tool family that the toolset declares. Each of the five names works as a key in the toolset's optional `configs` object, where it carries that member's overrides. The keys are optional and may be null, and an absent key leaves the member on its defaults.